On Monday morning Lukas opens a new Claude Code session, types `/code-review`, and sees `Reusing high effort, the level you typed last time`. He set nothing today and is puzzled.

The notice comes from a memory in `/code-review`. When no effort level is typed, the review reuses the last level from `low` through `max` that you typed, even in an earlier session. Lukas typed `/code-review high` on Friday, so that level carried over. Typing another one, such as `/code-review low`, changes what later runs reuse.

Three cases work differently. A level passed in a non-interactive `-p` run doesn't update the remembered level. `ultra`, which launches the cloud review, neither uses nor updates it. And someone who has never typed a level gets a review at the session's current effort.